A market data specialist has cloned Anthropic's financial services repository on GitHub and wants to find what outside data companies contributed, without wading through everything else.

In anthropics/financial-services, the `plugins/` directory is divided into three parts:

```
plugins/
├── agent-plugins/
├── vertical-plugins/
└── partner-built/
```

What he wants is in `partner-built/`, which holds the partner plugins from LSEG and S&P Global. The other two folders serve different purposes. `agent-plugins/` contains the named agents, the end-to-end workflow agents such as Market Researcher, with one self-contained plugin for each. `vertical-plugins/` is organized by FSI vertical, meaning an area of financial-services work, and holds the skill sources, commands and MCPs for each one. Someone tracing a whole agent starts in the first folder, and someone looking for the original of a skill starts in the second.